The legacy Usage and Cost API sets different expectations for steady and for brief traffic from Claude Console organizations. For sustained use, it supports polling once per minute. More frequent calls are acceptable in short bursts, for example while downloading the pages of a paginated report. Dashboards that need frequent updates should cache results. The API consists of `/v1/organizations/usage_report/messages` and `/v1/organizations/cost_report`.